Guessing a class name from a pattern goes wrong in one spot of the Claude API Java SDK. After seeing `BetaTool*`, `BetaStopReason` and `BetaMessage`, a developer may expect the request class for `client.beta().messages()` to start with `Beta` as well. It breaks the pattern: the beta request class is plain `MessageCreateParams`, spelled exactly like the non-beta one. What makes it the beta type is the package it is imported from, `com.anthropic.models.beta.messages`.